**I passed `skills="all"` and `setting_sources=[]` in the Python Claude Agent SDK, and no skills load. Shouldn't "all" cover everything?**

The value `"all"` covers only skills that the SDK has discovered, and your empty list turns discovery off. The Claude Agent SDK finds skills through the `user` and `project` setting sources. If you set `setting_sources` (`settingSources` in TypeScript) explicitly and leave those sources out, it loads no skills.

```python
# Skills not loaded
options = ClaudeAgentOptions(setting_sources=[], skills="all")

# Skills loaded
options = ClaudeAgentOptions(
    setting_sources=["user", "project"],
    skills="all",
)
```

TypeScript behaves the same way: `settingSources: []` loads nothing, and `settingSources: ["user", "project"]` loads the skills. With default `query()` options, both sources are loaded already.